**Subscribing to a participant's raw video on Windows**

To have a user's raw YUV420 frames delivered to your own code in the Zoom Video SDK for Windows, you supply two arguments: a resolution, such as `ZoomVideoSDKResolution_720P`, and a delegate object that implements `IZoomVideoSDKRawDataPipeDelegate` and receives the frames. In the line below from the Zoom plugin's `video-sdk/windows` skill, `renderer` is that delegate:

```cpp
pipe->subscribe(ZoomVideoSDKResolution_720P, renderer);
```

The `pipe` variable is an `IZoomVideoSDKRawDataPipe*`, which the application obtains beforehand by calling `user->GetVideoPipe()`.